A ferry operator's timetable agent starts failing its model requests on the morning after a colleague edited workspace settings. The developer reads the error text closely, finds no mention of a region or location, and rules the settings change out.

That conclusion is premature. In a Claude Managed Agents session with async tools (beta, header `managed-agents-2026-04-01`), one cause of a `model_request_failed_error` event is that the workspace doesn't allow the session's inference geography, and the error's message doesn't name the geography. The event type doesn't settle the matter either, because other failed model requests use the same one.

Compare the session's inference geography with what the workspace allows. If it has been disallowed, allow it again and then send a message to the session.